# How to prepare your Claude Code login before leaving sessions unattended

An expired claude.ai login can stall work while you are away. A Remote Control session can stop working until your next sign-in, and a background session in agent view halts unless it has another credential to use. These steps reduce that risk.

1. **Check the current state.** Run `/status` in Claude Code. A `Login` row that reads `Expired — log in again` means the login has already lapsed, and you can see this before any request fails.

2. **Look for the expiry warning.** A stored login has two end dates. Beginning on the earlier one, Claude Code shows text like `login expires in 3 days`. The absence of a warning proves little if you are using a different credential, because it appears only when the claude.ai login is the active one.

3. **Renew early.** Run `/login` before you step away instead of waiting for the login to run out.

4. **Know your alternative.** If the login does expire, you can use Claude Console billing rather than signing in to claude.ai again. Continuing a conversation after the switch sends its earlier messages to your Console organization. Team and Enterprise plan users should ask their administrator first, as the organization may restrict the credentials allowed.

5. **Treat cloud sessions separately.** They always run on your subscription credentials. Placing `ANTHROPIC_API_KEY` or `ANTHROPIC_AUTH_TOKEN` in the cloud environment will not replace those credentials.